# Code review: a staging setup for the MCP Inspector CLI

The change prepares environment variables and flags for MCP Inspector CLI runs against a staging MCP server.

```bash
export MCP_INSPECTOR_PERSIST_TOKENS=access
flags=(--client-id "$CLIENT_ID" --client-secret "$CLIENT_SECRET")
```

It also gives the server two custom `headers`:

```
X-Environment: staging
Cookie: session=abc123
```

**On `MCP_INSPECTOR_PERSIST_TOKENS=access`.** The description says every run should start from a fresh login. The value `access` drops refresh tokens but still keeps access tokens. Use `none`, which forces authorization on each run. The remaining value, `all`, is the default.

**On the flags.** These take priority over `~/.mcp-inspector/storage/client.json`, and `--client-metadata-url` would too. That file holds install-level settings (client metadata URL, enterprise IdP, web callback path) and is what the web client's **Client Settings** dialog saves. Please add a comment so that anyone who edits that dialog knows the script's flags win.

**On `X-Environment`.** This works if the OAuth endpoints share the MCP server's origin. There the Inspector adds custom headers to protected-resource and authorization-server discovery, client registration, the code exchange, refresh and revocation, so OAuth is routed to the same tenant as the MCP endpoint. If the authorization server is on another origin, it will never see the header. The Inspector withholds it because the server under test named that authorization server and custom headers often hold credentials.

**On `Cookie`.** Do not rely on it for OAuth calls. The Inspector never copies `Cookie`, `Authorization`, or framing and content-negotiation headers onto them. A custom header also cannot replace one that the OAuth request already sets.